**`--append-system-prompt`, `--mcp-config`, and `--settings` in scripted Claude Code runs**

These three flags explicitly pass in what a scripted Claude Code run needs. They're relevant alongside `--bare`, the flag that skips the hooks, skills, MCP servers, and `CLAUDE.md` files from your repo and home directory. One exception matters: hooks you pass with `--settings` don't run under `--bare`. If the run depends on those hooks, leave `--bare` off.